**`grant_required` (HTTP 400)**

`grant_required` is an error code of the Claude API's beta Create External Storage endpoint (`POST /v1/organizations/external_storage`, beta header `efs-2026-10-01`), which registers a bucket in an organization's own cloud account. It arrives with HTTP status 400 in `error.details.error_code` and means that Anthropic's approval of External Storage is missing. The approval can be missing for the organization, for the Workspace or, when the storage is bound to a user profile, for that user profile. Contacting your Anthropic account team is the way to resolve it.